Decision rules that hold real figures need a measurement behind them. For a Claude API workload whose latency changes are about to be compared on an eval, the figures come from running the current setup twice, side by side on identical tasks, and noting how far apart the two land in time and in quality. That run supplies data for pricing the plan too, and for the check of the eval that precedes each search. A measured latency search calls the gap between the two copies the noise.